Canopy's build plan, in Anthropic's archived `riv2025-long-horizon-coding-agent-demo` repository, requires the coding agent to write an AWS Cloud Development Kit (CDK) stack in TypeScript. The required resources are a single-table DynamoDB table with global secondary indexes, a Node.js 20 Lambda function bundled with esbuild, an API Gateway HTTP API with CORS configured for the frontend origin, an S3 bucket for static assets, a CloudFront distribution with single-page-app routing, and least-privilege IAM roles. The stack's outputs, declared as `CfnOutput`, are `ApiUrl`, `FrontendBucketName`, `DistributionId` and `DistributionDomain`.